Nested objects, optional parameters and format-sensitive values are the kinds of tool input where showing Claude real, valid samples is particularly useful. A tool definition in the Claude API holds such samples in an optional field named `input_examples`. Because the API puts them in the prompt beside the tool's schema, every sample raises the input token count: expect about 200 tokens for one with nested objects and about 100 for one with only a few flat values. A booking tool with two nested samples would add around 400 input tokens.